**What the Cloud tab shows for a GitHub repository**

The **Cloud** tab in the Claude Code VS Code extension, named **Web** before v2.1.333, is where claude.ai subscribers find cloud sessions to resume locally. Its contents depend on the folder open in VS Code. If that folder is a GitHub repository, the tab shows only the cloud sessions for that repository, and sessions belonging to other repositories are left out. You reach the tab from Session history or from the sessions list.